Two friends at a co-working space ask for a closing summary at awkward moments. Jonas, a podcast producer, has an agent that is still working. Lucia, a florist, has scoped her agent but launched nothing.

The `wrap-up` skill in the GitHub repository anthropics/launch-your-agent, which closes out Claude Managed Agent builds, covers both cases. For Jonas, a Managed Agents session still has the status `running`. The skill tells Claude to say so and to put the choice to him with AskUserQuestion: wait for the session, or wrap with what is done. The decision is his.

For Lucia, the skill wraps the plan only. The usual parts of the wrap-up, such as the overview page and the recap, still apply, but the status reads "○ Planned" because nothing has been launched yet.